# Walkthrough: reading one week of Claude Academy enrollment changes

Priya keeps a local copy of her Claude Enterprise organization's Claude Academy enrollments, the records of which member joined which course. She wants the changes from October 1 up to October 8, 2026, using the Admin API endpoint `GET /v1/organizations/academy/enrollments`.

She builds the query parameters in Python:

```python
params = {
    "order_by": "updated_at",
    "order": "asc",
    "limit": 500,
    "updated_at[gte]": "2026-10-01T00:00:00Z",
    "updated_at[lt]": "2026-10-08T00:00:00Z",
}

def params_for_next(response):
    if response["next_page"] is None:
        return None  # last page
    return {**params, "page": response["next_page"]}
```

The first three entries override defaults, which are `created_at`, `desc` and 20. Any `limit` from 1 to 1,000 is valid. All parameters are optional in general, but the time filters depend on `order_by=updated_at`, and each time must state its time zone, as the trailing `Z` does. The `gte` and `gt` filters set where to read from, while `lte` and `lt` set where to read to.

The helper copies the original filters and order into each later request and adds `page`. It stops when `next_page` is `null`.

Three results need handling:

- Some enrollments may have last changed slightly before October 1, which `gte` and `gt` permit. Priya saves by `id`, so a record she already has is overwritten.
- An enrollment with an old `created_at` may be new to her. When a member moves an enrollment from a personal account to the organization, it counts toward the organization, and the move is one of the events behind `updated_at`.
- Her copy may hold rows that no longer exist. An enrollment is deleted when the member deletes their Claude Academy data or their Claude account.